# Design note: gateway settings whose mistakes surface at request time

Two settings of Claude Desktop on third-party (3P) depend on what the gateway and provider really accept. A wrong value shows up as failures for users.

## The default model under discovery

With `inferenceModels` unset, `defaultModel` (version 20.24353.0 or later) names the model that new sessions start on. Appearing in the gateway's list doesn't prove that a user has access. If the gateway refuses the model to someone, that person's new sessions fail until they select a different model. The default should therefore be a model that every user may use.

## The declared context window

Each session assumes a context window for its model and compacts a long conversation to stay inside it, regardless of how much more the provider would take. Where sessions assume 200K tokens but the deployment accepts 1M-token requests, the larger window is declared on the `inferenceModels` entry. For a model that isn't an alias of a Claude model with a native 1M window, the declaration uses two fields:

```json
{
  "inferenceModels": [
    { "name": "acme-claude-large", "supports1m": true, "prefer1m": true }
  ]
}
```

After a relaunch, new chats, tasks, and Code sessions on this model request the 1M window. Omitting `prefer1m` limits the larger window to sessions that a user starts on the **1M context window** entry.

Make this declaration only when the model accepts the larger requests. An overstated window lets requests grow beyond the real limit, and the provider rejects them. Recovery through a gateway has a condition: the session compacts only when the gateway forwards the provider's too-long error without altering it.